The skills-qa review in the legal-builder-hub plugin, from Anthropic's claude-for-legal repository, rates a community skill as "Some Concern" when it has bundled `references/` but no `last_verified` field, the date on which the author last confirmed those references were current. A skill that omits the freshness fields from its `SKILL.md` frontmatter is flagged "freshness unknown", and the hub warns the user twice over: at install and at invocation.